**Full wording of Claude's edited-history error, for a runbook?**

*Need the literal text so teammates can recognize it.*

The Claude API returns this 400 when a preserved thinking block (one sent back from an earlier turn) fails the history-editing check, for example on Claude Fable 5.2 or Claude Opus 5.6:

```
messages.N.content.M: Invalid `signature` in `thinking` block. The block is bound to a different conversation. Remove the block, or set `thinking.block_binding.prefix_mismatch_behavior` to "drop_block".
```

Two more sentences can follow. One names the beta header and is added when the request didn't send it. The other names the first message that changed, and it is optional. Tell teammates to look for the "bound to a different conversation" sentence: the same leading clause without it means a tampered signature, which is a different problem.